An `"errored"` result in Claude's Message Batches API carries its API error at `result.result.error.error` in TypeScript, with `error` appearing twice in the path. That object's `type` guides the next step. The value `"invalid_request_error"` signals a validation error, so the request must be fixed before a retry. Other types are treated as server errors that are safe to retry.

```typescript
for await (const result of await client.messages.batches.results(
  messageBatch.id,
)) {
  if (result.result.type === "errored") {
    const apiError = result.result.error.error;
    if (apiError.type === "invalid_request_error") {
      console.log(`[${result.custom_id}] Validation error - fix and retry`);
    } else {
      console.log(`[${result.custom_id}] Server error - safe to retry`);
    }
  }
}
```